A learning manager at a logistics firm has been asked to write Claude training for four hundred staff. She has plenty of opinions from colleagues about what "good use" looks like, but she wants evidence about how people actually improve.

Anthropic's AI Fluency Index fits that need. The Index studies how people get better at working with Claude over time. Its early data came from Chat, and Anthropic later extended it to Claude Code and Claude Cowork. Across those three products it covers over 50,000 conversations, measured against 11 behavioral AI fluency indicators.

Because the Index spans all three, she can use its findings whether a team talks to Claude in Chat or hands work to Claude Code or Claude Cowork. Its early central finding gives her a starting point: some skills grow naturally with practice, while others need deliberate, repeated teaching.